The tres-ledger-link skill of the TRES Finance plugin for Claude Code sets encoding rules for the query string of a ledger URL. Every value is URL-encoded, so a space is written as `%20`. Commas are treated in two ways: a comma that occurs inside a single value is encoded, while a literal comma serves as the delimiter between distinct items of a multi-select array filter.

```
dateType=Custom%20date
platforms=ethereum,bitcoin
```

The first line shows an encoded space, and the second shows two items separated by a literal comma.